**`compaction` entries and top-level `usage`**

A `compaction` entry is an item in `usage.iterations`, the per-iteration token breakdown of the Claude beta Messages API. It reports the tokens of the compaction operation, the server-side request that summarizes a context being closed. Those tokens are not included in the top-level `usage` fields. Reading the top-level fields alone therefore does not show what a compaction operation used.